Workspaces, external keys, telemetry destinations, and the Usage and Cost Analytics API are the four Admin API route groups that Claude Platform on AWS provides. No other Admin API route is available there. Workspaces have console alternatives as well: you can create, update or archive one in the AWS Console, or do the same in the Claude Console provided that you hold the Admin role.